A data engineer returns to the same long Claude Code conversation many times a day. A background startup script supplies a summary of the warehouse schema, and Claude's conversation has collected the identical summary over and over, once per return.

The script is an async `SessionStart` hook, meaning a command hook with `"async": true` whose JSON fields `additionalContext` and `systemMessage` go to Claude. Before v2.1.295, Claude Code added the same text from such a hook to the conversation again on every resume.

Moving to Claude Code v2.1.295 or later ends the repeats without changes to the script. The hook still runs each time the event fires, but output matching what Claude last received from it is skipped, unless a synchronous `SessionStart` hook has added other text since. The summary arrives again when it changes, and on the hook's next run after a compaction or `/clear`.